**What mechanism links Claude to Synapse.org?**

*How does Claude reach Synapse at all? Is it a separate kind of feature that I have to learn?*

It uses a capability that Claude already has: remote connectors. The Synapse.org integration by Sage Bionetworks depends on Claude's ability to use them, so you set it up as a connector. An individual user opens Synapse.org in the connectors directory, connects it to Claude and authenticates with a Synapse.org account. On Team and Enterprise plans, an Organization Owner adds it for the team under Organization settings > Connectors. For technical details of the integration, consult Synapse's MCP Server Documentation.